"Why did the briefing just stop?" asks an editor testing a newsroom background-research bot. The bot runs Claude Opus 5.6 with a server-side tool inside a hand-written Python streaming loop, and the loop quits whenever it finds no tool call to execute.

The logged `stop_reason` is `"pause_turn"`. On the Claude API that value means a server-side tool reached its iteration limit. To continue, append the assistant turn to `messages` and send the request again. This check goes before the test for missing `tool_use` blocks:

```python
response = stream.get_final_message()

if response.stop_reason == "pause_turn":
    messages.append({"role": "assistant", "content": response.content})
    continue  # back to the top of while True, which re-sends
```

No tool-result message accompanies a paused turn. Developers using the Python tool runner, `client.beta.messages.tool_runner(...)`, get this handled for them from `anthropic` 1.1.0, where the runner resumes `pause_turn` itself.